**Q: So I'm brand new to this, and honestly I have nothing written down about our process at all. What do I need to bring to `/process-doc` in Anthropic's Operations plugin?**

The name of the process is enough. The skill accepts three starting points: you can describe the process in your own words, paste documents that already exist, or give only the name. In that last case the skill has Claude ask you the right questions. Its own wording is: "Walk me through the process — describe it, paste existing docs, or just tell me the name and I'll ask the right questions." Whichever route you take, the skill then tells Claude to produce a complete standard operating procedure (SOP).